Asking Zoom AI Companion something like "What were the main action items?" from a Windows Meeting SDK app depends on holding the privilege to send queries. A user without it has to ask for it through `RequestSendQueryPrivilege()`, while a user who has it can pass the wide-string question to `SendQueryQuestion()`. Both methods live on `IMeetingSendQueryHandler`, and the partner-built Zoom plugin's example decides between them by first calling `CanSendQuery()`.

```cpp
void onQueryStateStarted(IMeetingSendQueryHandler* pHandler) override {
    if (pHandler) {
        if (pHandler->CanSendQuery()) {
            pHandler->SendQueryQuestion(L"What were the main action items?");
        } else {
            pHandler->RequestSendQueryPrivilege();
        }
    }
}
```